Two reps on the same territory research the same hospital procurement head a week apart. The first already had Claude save her. The second is about to do so and asks whether this will leave the team with two copies.

According to the contact-research skill in the Common Room plugin (anthropics/knowledge-work-plugins), contacts upsert: "Contacts upsert, so saving one that already exists updates it." An upsert is a write that creates a record when it is new and updates it when it exists. The second save therefore updates the procurement head's existing contact in Common Room.

Because that save can change a record a colleague relies on, the rep should read what Claude displays first. The skill tells Claude to ask before every write, show the fields and values, and afterwards report what was saved and anything rejected, with the reason.